Seat counts in a regional ferry line's reservation schema must be at least one. The Rust developer who wants Claude to fill that schema from passengers' messages is about to delete the rule by hand, since structured outputs do not support it.

Structured outputs make Claude's reply follow a JSON schema, but some constraints, such as `minimum`, are unsupported, and unsupported features return a 400 error. His schema has one:

```rust
let schema = json!({
    "type": "object",
    "properties": {
        "seats": { "type": "integer", "minimum": 1 },
    },
    "required": ["seats"],
    "additionalProperties": false,
});
```

The Claude Rust SDK provides `anthropic::json_schema::transform()` for this situation. It moves constraints that the API does not support into the descriptions of their fields, so the seat rule is sent as description text instead of as a keyword. He passes the raw schema through `transform()` before sending it, then uses the transformed schema for the `JsonOutputFormat` in the request's output config.